QA testers at a mobile app agency drop screenshots into Claude Code when they report layout bugs. A developer writing an archive viewer expects to render those pictures inline, but each spot holds only a line of bracketed text.

The Compliance API's local session transcripts, which cover sessions on users' machines in Claude Enterprise organizations, don't return images, PDFs, or other binary or structured blocks. Each such block becomes a `text` block in the pattern `[<block type> content not shown]`, with `truncated` set to `true`. A screenshot arrives from `/v1/compliance/apps/sessions/local/{session_id}/messages` like this:

```json
{
  "type": "text",
  "text": "[image content not shown]",
  "truncated": true
}
```

The placeholder records where an attachment occurred and what block type it was. The viewer can match the pattern and display a "not available" badge, and a word-count or search index can exclude these lines from user-written text.